Developers who have Go 1.26.11 or a later version can install the Claude API's command-line sign-in tool, `ant`, from source. The directory that receives the binary is `$(go env GOPATH)/bin`, and it needs to be on `PATH`. Below, the first line is the `go install` command, and the second extends `PATH` for a shell that doesn't already include that directory:

```bash
go install github.com/anthropics/anthropic-cli/v2/cmd/ant@latest
export PATH="$PATH:$(go env GOPATH)/bin"
```